Lost data and a bucket that Anthropic can no longer reach are the risks of reconfiguring Google Cloud customer-owned storage for Enterprise Frontier Safeguards (beta) after setup. Versioning stays on. Five features stay off: Requester Pays, a default hold, object retention, a retention policy, and soft delete. No extra lifecycle rule that deletes objects should be added. The labels, grants, roles, and rules in place should be neither edited nor removed, as they come from the Terraform setup file `customer-bucket-setup-gcs.tf`.